**Four mistaken assumptions about shared Claude artifacts**

**"A public link works until I change it."** On Team and Enterprise plans, "Anyone with the link" depends on the External sharing setting. If an owner switches it off, those links fail until it is switched back on, unless an owner has allowed that particular artifact. Owners can also take outside access away from an individual artifact.

**"Anyone with the link can open my doc or sheet without an account."** That holds for most Claude docs created after 4 PM PT on December 14, 2026. Docs older than that, and all sheets, open only for people signed in to Claude. The link gives view-only access to a doc or sheet, and a visitor who isn't signed in won't see comments, charts, diagrams, or some other parts.

**"Sharing ends when the creator leaves the company."** Artifacts shared with an organization stay shared after the creator's departure. Their place on Explore depends on the plan. Team plans keep any that were already showing. Enterprise plans keep them only when someone turned on "Show on Explore," an owner added them, or they're featured. An owner or Admin can take them off.

**"An artifact is safe to open because it opens in Claude."** The person who sent it still matters. Handle another person's artifact as you would a file from a sender you don't know, and open shared artifacts only when they come from people you trust.